The Privacy Policy, the Data Processing Addendum, and the Help Center articles are the three places where Anthropic explains how it handles personal data. Anthropic names these three resources when describing its approach to GDPR or related issues. A person with a question about the company's treatment of personal data can consult them for Anthropic's own explanation.